**I'd rather not do the multiplier math. What do prompt cache hits cost in dollars on the Claude models with reduced read rates?**

A cache hit is a request retrieving prompt content that an earlier request stored in the cache. Its price varies by model. Per million tokens, in USD:

| Model | Cache hit price |
| --- | --- |
| Claude Fable 5.2 and Claude Mythos 5.2 | $0.20 |
| Claude Fable 5.1 and Claude Mythos 5.1 | $0.25 |
| Claude Opus 5.6 and Claude Opus 5.5 | $0.20 |
| Claude Sonnet 5.6 and Claude Sonnet 5.5 | $0.10 |

Fable 5.2 and Opus 5.6 land on the same $0.20 through different math: 0.025x of $8 and 0.05x of $4. Models outside this table pay 0.1x their base input price.